The komoot connector is a listing in the Claude marketplace that carries the tagline "Discover outdoor routes and highlights". It connects Claude to komoot, a service that helps people discover outdoor routes and points of interest near any location. Once the connector is added to Claude, a person can ask about a place and have Claude draw on komoot to find routes and notable spots around it.